**Our clients send the `self-hosted-2026-12-01` beta. Can they stay as they are when we roll self-hosted Claude Managed Agents back to 0.17.0?**

No, change them. Releases 0.17.0 and earlier can refuse the `self-hosted-2026-12-01` beta, so a client that still uses it may be turned away by the older release. When you return to 0.17.0 or anything before it, take that beta out of your clients. Timing is part of the instruction: make the removal while the clients are stopped. This applies to the old release you are going back to, so check its version number against 0.17.0 when planning the rollback.